An HR director sees that the legal team at her company already has an automation platform running. She wants it for her own department but has no developers to spare. If the platform is Athena Intelligence, whose autonomous work is powered mostly by Claude, Anthropic's case study on the company suggests she may not need them. Athena workflows are configured with natural language system prompts, meaning instructions written in ordinary language, so business users can set up and adjust them without developers. The case study says new departments are onboarded in hours, because natural language configuration replaces custom model training. That timing applies after the initial deployment, which the study puts at 4–8 weeks for production enterprise workflows.